**Compliant and Non-Compliant Drafts under the earnings-analysis Skill**

Anthropic's anthropics/financial-services repository includes the earnings-analysis skill, within the earnings-reviewer plugin, for writing quarterly earnings update reports on covered companies. The comparison below sets a draft that breaks its rules beside one that follows them.

| Area | Draft that breaks the rules | Draft that follows them |
|---|---|---|
| Earnings call | It relies on an outdated call from training data, which the skill names as a common mistake. | It uses the latest earnings, found by searching. |
| Tables | It reproduces a full P&L, cash flow statement or balance sheet. | It has 1-3 summary tables of key metrics and assumes the reader has seen the initiation report. |
| Forward estimates | It prints new figures with no comparison or reason. | It updates estimates from the results, shows old versus new clearly, and explains what changed and why. |
| Figures and tables | Some carry no source. | Every one cites specific sources, as the skill makes mandatory. |
| Links | URLs are pasted as plain text. | Document names appear in Word as blue, underlined links that open with Ctrl+Click. |
| SEC filings | They are named without a link. | All are hyperlinked to the EDGAR viewer. |
| Beat/miss analysis | The consensus estimate has no attribution. | The consensus source is cited with a date. |
| Guidance changes | Only current guidance is cited. | Both current and prior guidance sources are cited. |

Two further items on the skill's verification checklist complete a compliant draft. Key statistics carry footnotes, and a "Sources" section at the end of the report lists all materials with clickable URLs.